**Our old federation rule never cared whether the service account belonged to the workspace. Is that still true if we enable it for all workspaces?**

That changes. In the Claude API's beta workload identity federation rules, each minted OAuth access token is scoped to one workspace. For rules enabled via `workspace_ids` or `applies_to_all_workspaces`, the target service account must be a member of that workspace. The service account is implicitly a member of the default workspace. Rules that carry only the legacy `workspace_id` binding do not enforce membership, which fits the behavior you remember. Before setting `applies_to_all_workspaces` to `true` through the Update Federation Rule endpoint, check that the service account is a member of each workspace where you need tokens.